**Q: Two Bedrock questions for self-hosted Claude Managed Agents. Where does the `us.anthropic.` in our model IDs come from, and must we upgrade the server whenever a new Claude model ships?**

The prefix comes from `inference.model_id_prefix` (`CMA_INFERENCE__MODEL_ID_PREFIX`), the text that the server puts before each model ID. Its default is `us.anthropic.`, and that default becomes `anthropic.` when `inference.api`, the choice of Bedrock API, is `messages`. Set it yourself to use different text.

For new models, look at `inference.list_models` (`CMA_INFERENCE__LIST_MODELS`), which defaults to `true`. It has the server read Amazon Bedrock's lists of Claude models, and those lists let agents use a model that came out after your server's release. Both settings apply only to the `bedrock` provider.